Buyers preparing first-round bids need sufficient detail about the company for sale, yet a memorandum that grows too long goes unread. A total of 40-60 pages is the range chosen to meet both concerns. The figure appears in the drafting guidelines of cim-builder, the skill in Anthropic's Investment Banking plugin that drafts Confidential Information Memorandums for sell-side M&A processes.